**API changes and memory tool changes share one history on Bedrock**

Suppose a memory in an Amazon Bedrock memory store is changed once by an API call and once more by a memory tool. The memory's history gains two entries, one per change, because both routes are recorded in the beta Claude API. Each of these entries is called a memory version, carries an ID of the form `memver_...`, and is returned as a `BetaManagedAgentsBedrockMemoryVersion` object that states the change and who made it.